**Slow tools and custom tool permissions**

Hana builds an agent for a video studio. One of its tools starts a render that takes a long time, and she has improvised a second tool only to check on progress. She also wants to set permissions for the tools she wrote herself. Her agent runs on Claude Managed Agents, and she works through Anthropic's `ant` CLI.

The features to look at are async tools and custom tool policies, both added in version 2.18.0 of the CLI on 2026-12-09. For async tools, the release added `status` on tool results, the `wait_20261101` tool and `capabilities.async_tools`.

Managed Agents gained two fields in that release. The `async_tools` field belongs on sessions and deployments, which is where Hana would look for her render job. The `permission_policy` field belongs on custom tools. She needs `ant` 2.18.0 or later to have this support.